**Help channels for MCPB**

MCPB, the MCP Bundle format that packages a local MCP server for Claude Desktop, has three places to get help, each for a different kind of question:

- GitHub issues of `modelcontextprotocol/mcpb`: bug reports and feature requests.
- The MCP specification repo, `modelcontextprotocol/modelcontextprotocol`: questions about the MCP protocol.
- Claude support: general Claude Desktop support.